**What on earth is a "conflict" in the Claude API? My request is well formed and authenticated, yet I got `conflict_error`.**

The request clashes with the current state of a resource, which the API reports as HTTP 409. Two typical situations cause it: the resource was modified concurrently, or you supplied a value that must be unique and it's already in use.

Resolve the conflict, then retry the request. For a uniqueness clash, that can mean choosing a value that isn't taken.

Note that the SDK's automatic retries include status 409 unless the response's `x-should-retry` header says otherwise, up to two retries by default. When a 409 still reaches your code, clearing the conflict is your job before the next attempt.